**Fields of a `search_mcp_registry` result**

`search_mcp_registry`, the MCP directory search tool described in the cowork-plugin-customizer skill of Anthropic's knowledge-work-plugins repository, returns six fields with each result:

- `name`: the MCP's display name
- `description`: a one-liner description
- `tools`: the list of tool names the MCP provides
- `url`: the MCP endpoint URL, used in `.mcp.json`
- `directoryUuid`: the UUID for use with `suggest_connectors`, the tool that displays Connect buttons
- `connected`: a boolean saying whether the user has this MCP connected